**Spot check: can you account for an Agent Skill in ten minutes?**

Pick any custom Agent Skill that your organization runs (a directory with `SKILL.md` and bundled files) and try to answer the seven questions below. The first five should come straight from your internal registry, a catalog that you maintain yourself with five fields per Skill.

| Question | Where the answer lives |
| --- | --- |
| Which workflow does it support? | Purpose |
| Which team or person maintains it? | Owner |
| What is deployed right now? | Version |
| Which MCP servers, packages or external services must be present? | Dependencies |
| When was it last evaluated, and how did it do? | Evaluation status |
| Are the deployed files the ones that were reviewed? | A checksum computed on the reviewed Skill and verified at deployment time |
| Where did those files come from? | Signed commits in the Skill repository |

Read the gaps as findings. An empty Owner field means that nobody is recorded as responsible for maintenance. An Evaluation status with results but no date is incomplete, since the field is meant to carry both. A checksum that was computed after review but never compared at deployment leaves the control half done, and unsigned commits leave provenance unconfirmed.

One more signal appears before you open any record. If finding the Skill was hard because one team writes `formatting-sales-reports` and another uses an unrelated style, the naming convention is not yet consistent across the organization, and it should be.